**How Claude Code protects a stored login on Windows and Linux**

Access to a saved Claude Code login on Windows depends on the user profile directory: the credentials file takes on that directory's access controls, which by default leave it restricted to the user's own account. The Windows path is `%USERPROFILE%\.claude\.credentials.json`. Linux relies on a file mode instead, `0600`, applied to a file of the same name under the home directory, `~/.claude/.credentials.json`.